When an organization service account should join a workspace, the request is POST /v1/organizations/service_accounts/{service_account_id}/workspaces, and the response comes back in Go as an `*anthropic.BetaServiceAccountWorkspaceMember`. The Anthropic Go SDK makes this request through the beta method `client.Beta.Organization.ServiceAccounts.Workspaces.Add`. The call below passes `ctx`, a `context.Context`, then the `serviceAccountID` string, then the params value, and `client` is the SDK client.

```go
// params is an anthropic.BetaOrganizationServiceAccountWorkspaceAddParams
member, err := client.Beta.Organization.ServiceAccounts.Workspaces.Add(ctx, serviceAccountID, params)
```